**Q: If I remove a Claude Tag federated connection, is all access gone instantly?**

Not entirely. Removing the connection in the console is how you cut off Federated agent access. Claude stops using a removed gateway at once, and a removed cloud role or authorization server within about a minute. Anything already issued keeps its own lifetime:

- An identity token lasts 10 minutes from when it was issued.
- AWS credentials already exchanged last 1 hour, the role session length.
- A Google Cloud credential already exchanged lasts as long as Google Cloud issued it for.
- An access token from your authorization server lasts for the `expires_in` that your server returned.